The **Remove** button, shown as "✕" on a person's row in **Manage access**, ends that person's delegated access to smart reports in Claude Enterprise. Delegated access lets a non-admin run reports on assigned groups, departments, or cost centers. The removal takes effect right away, and a confirmation says the person can no longer run reports. **Manage access** is found under **Analytics > Smart reports** and is open to Owners, Primary Owners, and custom roles with both the **Analytics** and **Identity & Access** permissions.